# Worked Example: Measuring Prompt Caching in the Claude Agent SDK (Python)

The Claude Agent SDK caches the system prompt and tool schemas automatically after the first call. To see the effect, send one query twice with identical options and compare token counts. Here `expense_options` is the `ClaudeAgentOptions` object of an expense-approval agent, and each loop pass opens a new `ClaudeSDKClient`.

```python
for i in range(2):
    async with ClaudeSDKClient(options=expense_options) as client:
        await client.query("Coffee, $6")
        messages = [m async for m in client.receive_response()]
    usage = messages[-1].usage or {}
    print(
        f"Run {i + 1}: cache_creation={usage.get('cache_creation_input_tokens', 0):>5} "
        f"cache_read={usage.get('cache_read_input_tokens', 0):>5} "
        f"input={usage.get('input_tokens', 0):>5}"
    )
```

Indexing with `messages[-1]` is safe because `receive_response()` guarantees that `ResultMessage`, the closing event of a run, is yielded last. Its `usage` dictionary reports cache writes under `cache_creation_input_tokens`, cache reads under `cache_read_input_tokens`, and input tokens under `input_tokens`.

The Claude Cookbook notebook "Migrating from the OpenAI Agents SDK", published March 9, 2026, ran this loop and recorded these values:

| Run | `cache_creation_input_tokens` | `cache_read_input_tokens` | `input_tokens` |
|---|---|---|---|
| 1 | 38,728 | 66,272 | 4 |
| 2 | 659 | 95,025 | 4 |

Cache writes fell sharply and cache reads rose, while `input_tokens` did not move. The first run already had reads because earlier calls with the same options had warmed the cache. From a cold start, the first run would be mostly cache creation and the second mostly cache reads.

No extra wiring is needed for these numbers, since every `ResultMessage` carries per-turn token usage and cost (`.usage` and `.total_cost_usd`). For monitoring beyond a single script, tracing in the SDK is OpenTelemetry-native and plugs into an observability stack that a team already runs, such as Grafana, Datadog, Honeycomb or Langfuse.